**Worked example: reading the response to a create-agent call**

A developer using Claude Managed Agents (beta) has created an agent, the stored configuration that sessions run on. The request supplied a name, a system prompt, the model string `"claude-opus-5-6"` and the pre-built toolset. Part of the response follows:

```json
{
  "id": "agent_01HqR2k7vXbZ9mNpL3wYcT8f",
  "type": "agent",
  "name": "Coding Assistant",
  "model": {
    "id": "claude-opus-5-6",
    "effort": { "type": "medium" },
    "speed": "standard"
  },
  "tools": [
    {
      "type": "agent_toolset_20260401",
      "default_config": {
        "permission_policy": { "type": "always_allow" }
      }
    }
  ],
  "multiagent": null,
  "version": 1,
  "created_at": "2026-04-03T18:24:10.412Z",
  "updated_at": "2026-04-03T18:24:10.412Z",
  "archived_at": null
}
```

*Echoed values.* `name` and the toolset type come back as sent.

*Filled-in defaults.* The request omitted effort and speed, so the response completes the `model` object for `claude-opus-5-6` with `medium` effort and `standard` speed. Under the toolset, `default_config` reports the permission policy `always_allow`. That is the default for `agent_toolset_20260401`, and it holds unless the developer configures a policy.

*Added values.* The platform assigns `id`, `type`, `version` and the timestamps `created_at`, `updated_at` and `archived_at`.

*Unused field.* `multiagent` is `null` here. Setting it would allow this agent to delegate to other agents as subagents or in dynamic workflows, and optionally to consult an advisor model. Choosing the type `multiagent_20261001` leaves dynamic workflows on until they are disabled.

*Next experiment.* To try a different model once, the developer can override `model` for one session. The override swaps out the agent's entire `model` object, including its `effort`, so any desired effort level must be written in the override's `model` object.